Priya leads a small team building a side-panel app for support agents who handle customers through Zoom Contact Center. Her testers keep reporting the same thing: an agent types half a note for one customer, jumps to another conversation, comes back, and the note is gone. She wants written guidance on how such an app should behave.

Anthropic's knowledge-work-plugins repository on GitHub has it. The Zoom plugin, kept in the repository's `partner-built` folder, is a Claude plugin for planning, building and debugging Zoom integrations. Among its use-case guides is "Contact Center App Lifecycle and Context Switching," which covers building a Contact Center app that survives engagement switching without losing in-progress work. The file sits at:

```
partner-built/zoom-plugin/skills/general/use-cases/contact-center-app-lifecycle-and-context-switching.md
```

The guide describes the problem, a six-step recommended pattern and four failure modes to avoid.